**A clean import that proved nothing**

An amateur football league migrated its coaches' calendar tokens from an old spreadsheet, and every row was accepted. The developer marked the migration as verified. A week later, several coaches say the fixture agent never updated their calendars.

Acceptance was not a test. In Claude Managed Agents (beta), credentials added to a vault (one end user's set of third-party credentials) are stored exactly as supplied, and nothing validates them until a session runs. A stale or mistyped token is created as smoothly as a good one.

At runtime, the invalid credential appears as an authentication error or a downstream error. That error is emitted, but it doesn't block the session, which carries on. The league's app should therefore watch for errors emitted during each session, and it shouldn't read a successful create call, or a session that kept going, as evidence that a token works.